Turf is a self-hosted, autonomous infrastructure-as-code tool, meaning a tool that manages infrastructure described in configuration files. It is built on OpenTofu. The Claude marketplace lists Turf as a plugin at claude.com/marketplace/plugins/turf, where the listing describes using it from Claude Code to plan, apply and destroy Terraform-compatible configurations.